Running a service that signs short-lived JWTs is only part of setting up client assertions for Claude Platform OAuth, a beta service. Those JWTs carry signatures from your keys, so Anthropic accepts them once your organization has registered the signing service, which is known as your identity provider. The registration happens in the Claude Console, and the feature that handles it is Workload Identity Federation.